Email bounces at volume can harm a business's sending domain for months, and the harm extends to the mail that goes to real customers. An address that was inferred rather than verified is therefore handled apart from the rest: the prospect is flagged, and all such prospects go to the owner for approval as a separate group. Both the warning and the rule come from grow-pipeline, a sales outreach skill in Anthropic's Small Business plugin.